**Formatting of an impact report from Claude**

The formatting of an impact report created by Claude rests on four elements: intentional typography, a cohesive color palette, professional data visualizations and a clear information hierarchy. Each section balances comprehensive data against a presentation that can be scanned quickly. As a result, the report is detailed enough for board members who want depth and visual enough for donors who skim, so a nonprofit's single document can serve both reading styles.